**Q: Nothing in our Claude API research agent is failing, so can I budget by multiplying the typical task's cost by volume?**

That estimate will probably come in low. Spend concentrates in the expensive tail of a workload, meaning the small number of tasks that consume far more than the rest, and this holds even when every task succeeds. In one 20-problem research run that Anthropic published, two problems carried 43% of the total spend. The median task says little about those two. Look at per-task cost across the whole distribution, and when you compare Claude models, do it on the hardest tenth of the workload. Treat the 43% as directional, since it comes from one run, and measure your own traffic.